**Recurring work on Claude Managed Agents: which feature?**

*Each Monday I want an agent to triage the open tickets in our backlog. My plan was to keep one session alive all week and nudge it from a timer. Is there something built for this?*

Use a scheduled deployment. It is the Claude Managed Agents (beta) feature for recurring agent work: the deployment runs an agent on a cron schedule, and every firing creates a session. Your Monday triage would therefore produce one session per week, with no timer of your own to maintain.

Create the deployment with `POST /v1/deployments`, sending the header `anthropic-beta: managed-agents-2026-04-01`. In the Python and TypeScript SDKs, the method is `client.beta.deployments.create`, which adds that header automatically.